**Q: In my debugger `load()` returns `trace_stats`, yet the saved hillclimb files never contain it. Bug?**

That's intended. The hillclimb adapter's `load()` returns three diagnostic fields in memory: `warnings` (`string[]`), `errors` (`string[]`) and `trace_stats` (`object[]`). They exist so that `build-report.mjs` can print them, and they are visible only on stderr under `--check`.

Before writing `state.json` and `report.html`, `build-report.mjs` strips all three. The reason is their content: they can carry absolute paths and filesystem error text. To read the diagnostics, run with `--check` and watch stderr, because neither output file will have them.